**Permission prompts and dialogs in the peek panel**

A permission prompt can't be answered by replying in the peek panel of Claude Code's agent view (`claude agents`, research preview). The same holds for other dialogs, such as a sandbox prompt or an MCP server's request for input. To respond, press `→` while the reply input is empty. That attaches you to the background session, replacing agent view with the full interactive conversation, where you can answer the dialog.